Parallel tool calls from Claude's latest models take several forms: speculative searches run side by side during research, multiple files read at once to build context faster, and bash commands executed concurrently. The last of these can bottleneck system performance. The behavior is steerable, and this sample prompt tones it down for applications on the Claude API:

```text
Execute operations sequentially with brief pauses between each step to ensure stability.
```